Attendees who submit a StockPilot workshop solution are to be told that facilitators read every pull request and that what they wrote as feedback directly shapes the workshop's next run. Claude delivers that message along with the URL of the new pull request and a thank-you. This closing exchange is step 5, the last one, of the `submit-solution` skill in the anthropics/cwc-workshops GitHub repository.